Console output about a deprecated model can appear even in an application that has silenced Anthropic TypeScript SDK logging or routed it elsewhere. Two common measures don't suppress it: setting `logLevel: "off"` and passing your own logger through the `logger` client option. Deprecation warnings are possible at every log level. Those that concern a deprecated model or a deprecated `thinking` setting are emitted through `console.warn` whether or not a custom logger is set.